**Can I archive a Managed Agents agent temporarily and bring it back?**

*I'd like to tidy up by archiving an agent and an environment that we aren't using this month, then restore them for the next project.*

That plan won't work, because archiving either resource in Claude Managed Agents is permanent. Once an agent or an environment is archived, new sessions cannot reference it, so your next project could not start a session that points to either one.

If there is any chance you will create sessions with that agent or environment again, leave it unarchived. Reserve archiving for resources that you have retired for good. Sessions follow a similar rule: an archived session becomes read-only and has no unarchive.